**Default registration through the self-hosted Agent Proxy (Claude Code)**

Registering through the proxy is the default for any Claude Code self-hosted runner that has been given the address of the self-hosted Agent Proxy. Once a runner registers this way, both the runner and the sessions running on it hold tokens that work only through an Agent Proxy for their environment. This limit does not cover every token on the runner, because some tokens also work without the proxy.